**Claude Code OpenTelemetry metrics: alerts to consider**

Claude Code's OpenTelemetry metrics are time series data that Claude Code exports to a monitoring backend, and they can drive alerts there. Three alerts are common choices. The first fires on cost spikes, the second on unusual token consumption, and the third on a high volume of sessions coming from specific users. An organization that monitors Claude Code can begin its alerting with this set.